**Q: How do roles get handed out when a project starts, and what does each agent need to be given?**

As Anthropic describes it in "Building effective human-agent teams" (June 24, 2026), humans chat with the agents at project kickoff to figure out which roles to assign and how everyone will work together. Once the jobs are clear, an agent might spin up other agents so that specific tasks go to agents with the right memory and appropriate access. Anthropic stresses that agents need access to all the tools their job requires. Its examples are an agent handling data analysis, which might need BigQuery, and an agent performing QA, which might need the Playwright MCP.